Accidental secret exposure and git corruption are two risks that a Claude Code hook can guard against. When a codebase contains a `.git/` directory, secret files such as `credentials.json` and `secrets.yaml`, or the environment files `.env`, `.env.local` and `.env.production`, the claude-automation-recommender skill (claude-code-setup plugin) suggests refusing Edit/Write on those paths. The mechanism it names is a PreToolUse hook, listed in `hooks-patterns.md` under the heading Block Sensitive File Edits.